**`input_tokens` is larger than any prompt I sent. Bug?**

*Using the advisor tool. The reported input count exceeds my prompt size.*

That figure is a sum. In a Claude API response that uses the beta advisor tool, the executor model can run several iterations, such as one before consulting the advisor model and one after. Each top-level `usage` field, `input_tokens`, `output_tokens` and `cache_read_input_tokens` included, adds up that field over all executor iterations.

Every executor iteration sends the conversation again, and later inputs contain earlier output. The total therefore ends up bigger than any one prompt. Executor iterations with 412 and 1,348 input tokens, for instance, give a top-level `input_tokens` of 1,760. The individual numbers appear in `usage.iterations`.